**We plan to run Claude Tag on our own infrastructure. Do connectors and federated connections still work the way they do on Anthropic's hosting?**

Partly. In a self-hosted environment, Claude Tag sessions run on runners inside your network. Claude can still use the connectors an admin adds, but only through a self-hosted Agent Proxy, so you need that proxy in place for connectors to be usable. Agent Proxy is the network layer between the session's sandbox and external hosts, where credentials are injected into outbound requests. Federated connections are the part that doesn't carry over: they need an Anthropic-hosted environment. If you depend on federated connections, the sessions that use them have to run in an Anthropic-hosted environment.